**Cowork, Cowork in the cloud, and Chat and Cowork unified**

Custom roles on the Claude Enterprise plan list three capabilities related to Claude Cowork. Cowork grants access to Claude Cowork. Cowork in the cloud lets members run Cowork tasks on Anthropic's infrastructure instead of their own computer, so tasks can keep running across desktop, web, and mobile. Chat and Cowork unified lets members use the new unified Claude experience, which combines chat and Cowork. If the organization has a deprecation date for the separate chat and Cowork experience, the three stop being separate role capabilities after that date.